Data retention in a self-hosted Claude Managed Agents (beta) environment is set by the operator and cannot be enforced by Anthropic. Session content, meaning conversation content and tool outputs, passes through your worker and stays in your environment. Once it reaches the worker, it is outside Anthropic's data lifecycle controls. Retaining, redacting, or deleting that data according to your own policies is your responsibility.